Text written for Claude at a broad Claude Tag settings level is not replaced by text written at a narrower one. Every level that supplies text contributes, and the pieces are joined in order from broadest to narrowest. This additive rule differs from the nearest-level-wins rule used for settings such as `guest_policy`. It applies to `instructions`, visible in Terraform through the Anthropic provider's `anthropic_beta_claude_tag_slack_workspaces` data source.